**Q: How can Claude pick the right tool if I never show it the whole list?**

One approach is semantic tool discovery, which the Claude Cookbook recipe "Tool search with embeddings" (November 24, 2025) implements client-side in Python. Claude is given a `tool_search` tool and calls it with a natural language query. Your code then uses embeddings to match that query to the relevant tools and returns the matches. Claude can find the right capability without seeing all available tools upfront.

"Client-side" means that the search runs in your application. The recipe installs `sentence-transformers` and `numpy` alongside the `anthropic` SDK, and its conversation loop reads `query` and an optional `top_k` (default 5) from each `tool_search` call.